**Annotated helper: guarding the arguments of a dream (Python SDK)**

A dream is a Claude Managed Agents job, in research preview on the Claude API, that reorganizes an agent's memory store using past session transcripts. The wrapper below checks arguments before calling the Python SDK. It assumes `client` is an existing SDK client.

```python
DREAM_MODELS = {
    "claude-fable-5-2", "claude-fable-5-1", "claude-fable-5",
    "claude-opus-5-6", "claude-opus-5-5", "claude-opus-5",
    "claude-opus-4-8", "claude-opus-4-7",
    "claude-sonnet-5-6", "claude-sonnet-5-5", "claude-sonnet-5",
    "claude-sonnet-4-6", "claude-haiku-5-5",
}

def start_dream(client, store_id, session_ids, model="claude-opus-5-6"):
    if not store_id:
        raise ValueError("a memory store is required")
    if not 1 <= len(session_ids) <= 100:
        raise ValueError("pass 1 to 100 sessions")
    if model not in DREAM_MODELS:
        raise ValueError("model not supported for dreams")
    dream = client.beta.dreams.create(
        inputs=[
            {"type": "memory_store", "memory_store_id": store_id},
            {"type": "sessions", "session_ids": session_ids},
        ],
        model=model,
        instructions="Focus on coding-style preferences; ignore one-off debugging notes.",
    )
    return dream.id  # drm_01...
```

**The store check.** Every dream starts from a pre-existing memory store, which the pipeline verifies, deduplicates and reorganizes. A caller holding nothing but transcripts still has to supply one: create an empty memory store first, then pass its ID as the `memory_store` input.

**The session check.** The `sessions` input accepts as few as 1 and as many as 100 IDs. Their transcripts are searched for patterns and insights that get folded into the output.

**The model check.** Whichever model appears in `model` runs the dreaming pipeline, and only the thirteen in `DREAM_MODELS` are supported.

**The return value.** `client.beta.dreams.create` hands back a dream object, and `dream.id` is an identifier of the form `drm_01...`. The `instructions` argument is optional; the text shown suits a coding agent.